A developer sets `prefix_mismatch_behavior` and the Claude API still returns a 400 about thinking blocks. The error text shows why. If it says that `thinking` or `redacted_thinking` blocks "cannot be modified", the failure is the modified-block error, which that setting might leave in place. With tool use, those blocks must be passed back exactly as received. An error saying that a block is bound to a different conversation comes from another failure, the prefix check.